The prompt line "Generate a one-day meal plan for an athlete that meets their dietary restrictions" immediately gives Claude three pieces of information. The action to take is to generate. The thing to create is a meal plan. The key constraints are that the plan covers one day, is for an athlete, and meets dietary restrictions. The line comes from Claude Academy's course on Claude with Google Cloud's Vertex AI.